**Experienced Terraform user here. One brief network drop killed a create in `anthropics/anthropic` with no second attempt. Bug, or intended?**

Intended. After a dropped connection or a server error, the Anthropic Terraform provider doesn't retry most create requests. The first request might have succeeded even though the provider never saw a good response, and sending it again could produce two copies of the object. Skipping the retry avoids that duplicate.

This leaves the follow-up to you. The object might exist while being absent from Terraform state, so look for it and import it if you find it. Without the import, your next `terraform apply` can create the duplicate or fail.